**Reviewing the `setup` container for our Claude Enterprise MCP tunnel, I'm curious what it talks to. Is anything it calls still in beta?**

One thing is: by default, the setup component uses the tunnel certificate API, and that API is in beta. The exception is an install where you supply your own certificates, in which case the component doesn't use it.

In a typical install, `setup` creates the server certificate for `mcp-proxy` along with the certificate authority (CA) that signs it. It then adds the CA to the tunnel using a setup token, which lets Anthropic verify the proxy's certificate. Scheduled runs of `setup` renew the certificate. Keep track of expiry dates for both tokens and certificates.